Last Monday a subtitling service shipped a change meant to make its Claude API calls cheaper. Management now asks for proof. Total token use rose that week, yet the company's dubbing-script tool, which uses the same API key, also had a busy stretch.

Confirming savings after a cutover (the moment a change goes live) is a per-project read of the Usage and Cost Analytics API. Its reports cover the whole organization, and a key shared across projects blends their traffic. The rise could belong to either tool, so the result can't be attributed to the subtitling change.

The team needs a dedicated key or workspace for the subtitling service as a measurement prerequisite. With that in place, `api_key_ids[]` or `workspace_ids[]` narrows both the `/usage` and `/cost` reads to that project. Claude Enterprise organizations can't split by key or workspace.